**My pull request to the Anthropic Terraform provider retypes an attribute with a proper state upgrader, and it also tightens validation on another field. I take it the migration only excuses the retype and the validation still blocks?**

That's right. In the REVIEW.md of anthropics/terraform-provider-anthropic, the exception for a break that comes with a state migration covers the migrated type or attribute and the configuration edit that goes with it, and nothing else in the pull request. Narrowed validation stays blocking under this exception, as do a forced replacement and a different request sent at apply. REVIEW.md gives the reason directly: no migration helps with those changes.